A request that fails without ever reaching the Claude API can puzzle someone using the Rust SDK. One cause to check is the output limit: when `max_tokens` is greater than 21,333 and the timeout is still the default, the non-streaming call fails before it sends anything. That call is `create()`, and the remedy is to stream the request with `create_stream()`.

```rust
let mut stream = client.messages().create_stream(params).accumulate().await?;
```